**Putting the tags back around Claude's plan**

A regular expression capture group returns only what lies between the tags, so pulling Claude's plan out of its output removes the `<planning>` wrapper. The Claude Cookbook's synthetic test data notebook, written in Python, adds the wrapper back before saving the plan. It trims the captured text with `.strip()`, places `"<planning>\n"` in front and `"\n</planning>"` behind, and assigns the combined string to `planning_text`. Here `planning_match` is the match object from searching Claude's output for the plan.

```python
planning_text = "<planning>\n" + planning_match.group(1).strip() + "\n</planning>"
```